**Questions and Answers on the Zoom Plugin's Contact Center Android Runbook**

The Zoom plugin in Anthropic's knowledge-work-plugins repository includes a preflight runbook for Zoom Contact Center integrations on Android. These answers reflect its advice.

*In what order do the checks run?*
The integration surface is confirmed first, followed by required credentials and lifecycle order. Event/state handling comes fourth, and cleanup and upgrade posture comes fifth. The preflight continues with quick probes and then a fast decision tree.

*When is an `entryId` needed, and when an `apiKey`?*
The runbook assigns `entryId` to chat, video and ZVA entry points. It assigns `apiKey` to scheduled callback and to campaign/tag use cases.

*Are any other credentials involved?*
One further check is conditional. If the integration needs in-client app behavior, the Zoom App credentials and required scopes should be verified too.

*How should an app keep track of state?*
State should be tracked by `engagementId`, the identifier of an engagement. The runbook cautions against assuming a single engagement forever, and it asks that service and channel state stay isolated for each active engagement.

*What should survive a context switch?*
Draft and chat workflow state should not be lost when the app handles context-switch events.

*What does clean shutdown involve?*
The channel session should be ended and service resources released cleanly. For iOS integrations, the runbook adds that app lifecycle callbacks should be forwarded.